# Code review: a script that reruns MCP tunnel setup on Docker Compose

A teammate proposed running this on every host of a Claude Enterprise MCP tunnel deployed with Docker Compose, after deleting `data/` "for a clean start." The install uses a certificate authority (CA) that setup created, and the team has a new setup token.

```bash
docker compose run --rm -T setup
```

**Comment 1: don't delete `data/`.** The setup component writes its CA and the proxy's server certificate to `data/`, and it keeps a CA that it finds there. The directory can hold a CA that is already on the tunnel, so it has to stay.

**Comment 2: run on the first host only.** On an added host, setup can add a second CA to the tunnel and replace that host's certificate. Remove the added hosts from the plan.

**Comment 3: this command is for the tokenless case.** The short form is correct when setup needs no token, as with your own CA. When setup needs a token, or you were given a new one, use the version that prompts for it.

**Revised version**, run from the deployment directory on the first host:

```bash
(
  printf 'Setup token: '; read -rs API_TOKEN; echo
  export API_TOKEN
  docker compose run --rm -T -e API_TOKEN setup </dev/null
)
```

Paste the setup token at the prompt.

**Comment 4: state the success check.** A passing run's log ends with `init completed successfully`.

**Comment 5: note the release.** If the tunnel is a research preview, this procedure applies only on release 3.0.0 or later.